Secrets stored in files are exposed to any command that runs with your user's read access, and commands issued during an agent review have that access. The warning that follows is to choose a machine or CI runner where no file holds a secret. It comes from the README of the pull request review crew, the set of Claude agents in the `pr-review-crew/` folder of anthropics/claude-quickstarts.